**My teammate's Claude account is on Test users. Good enough for a trial run?**

*We want to check sign-up from our connector. She registered on our test server months ago, if that matters.*

It does, and her account won't do. The Claude account for this check has to meet two conditions: it's on the test app's **Test users** list, and its email address has no account on the test server. Hers passes the first and fails the second, so pick a Claude account with an unused address and make sure it's on the list.

Also deploy your changes to the test server first, and run the check in a browser that isn't logged in to your product. Signing in with Claude is a beta service, so the flow can change.